When a handler processes the notice that a user removed a Zoom app, it finds the details inside a `payload` object with five fields: `account_id`, `user_id`, `signature`, `deauthorization_time` and `client_id`. Outside the payload sit `event_ts` and `event`. In the sample shown by the zoom-oauth skill of the Zoom plugin (anthropics/knowledge-work-plugins), `deauthorization_time` looks like `"2019-06-17T13:52:28.632Z"`, `event_ts` is a number such as `1740439732278`, and `event` has the value `"app_deauthorized"`.